Three times in a row, Tunde ran the same undo in Claude Code on his data pipeline scripts, and three times he read `No files were restored`. Whether a retry can help depends on why the `/rewind` code restore failed.

When the session's file backups are gone, running `/rewind` again fails the same way. The changes have to be undone by another route: Tunde can ask Claude to reverse its edits, or he can restore the files from version control.

The other possibility is that Claude Code couldn't write or delete a file after he chose **Restore code**. In that case a retry is worthwhile, but only after he fixes whatever blocks the write, such as file permissions. With the block removed, he runs `/rewind` again.